**What's a TAT?**

*A colleague keeps saying we should use "TATs" for our Claude Managed Agents credentials. I can't find that anywhere in the API. Is it a separate feature from vaults?*

It is the same feature under an old name. Vaults were formerly known internally as TATs, short for Tool/Tenant Access Tokens. The name to look for now is vaults: the store for credentials that Anthropic manages and injects on an agent's behalf, without placing them in the sandbox.

In the SDK, you create one with `client.beta.vaults.create(...)`, add credentials with `client.beta.vaults.credentials.create(...)`, and reference it through `vault_ids` when creating a session. When your colleague says TATs, read it as vaults.